`mcp-tunnel` is the name, and `values.yaml` the values file, that Helm commands assume when you replace a connect token for a Claude Enterprise MCP tunnel. An install with another install name substitutes its own name for `mcp-tunnel` in every step and command. Docker Compose commands are run from the install's deployment directory. Argo CD and `kubectl apply`, Kustomize included, use the Helm instructions wherever the tool lacks its own. These defaults hold unless a step says otherwise.